**Review notes: a plan to script one setting into every Claude Code group configuration**

*Proposal.* An Enterprise organization runs Claude Code with group-based server-managed settings: one configuration per group of members and a catch-all for everyone else. Configurations don't merge with each other, so a restriction meant for all members has to appear in each one. The author wants a script to add it everywhere.

*Comment 1, choice of tool.* Approved. The Claude Code Managed Settings API is the way to copy a setting into every group configuration and the catch-all from a script. Record in the plan that this API is in beta.

*Comment 2, payload.* Blocking. The plan sends only the new setting. The API replaces the stored settings, so what goes in must be the configuration's full settings with the copied setting included.

*Comment 3, batching.* Blocking. The plan describes a single request for all groups. Each configuration, the catch-all included, is sent in its own request.

*Comment 4, credentials.* The author holds the Owner role and intends to create the key. The API requires an Admin API key, and only the Primary Owner can create one, so that step needs reassigning. Managing server-managed settings is open to two roles, Primary Owner and Owner, but key creation is narrower.

*Comment 5, access.* The plan suggests granting more people the Owner role so that they can help. Keep access to trusted personnel, because a settings change can apply to all users in the organization.

*Comment 6, cleanup.* The plan also removes two unused group configurations in the admin console. A deleted configuration can't be restored, so add a step that copies its settings first.